An Enterprise admin preparing Claude Science (beta) who wants some members excluded must act before flipping the switch, because every User, Admin, and Owner receives the capability whether or not they use Claude Science. Those members first need a custom role covering their features, their role set to **Custom**, and no custom role that includes the capability. Then, in **Organization settings > Capabilities**, the admin confirms **Cloud code execution and file creation** is on, enables the setting, and unchecks any listed custom roles that shouldn't have it. The setting in question is **Chat and Cowork unified**.